For Claude Fable 5.2, the "treat that answer as done" lines call for a case-by-case decision. They are two chat system prompt sentences offered for Claude Opus 5.5 that have the model consider an earlier answer settled and think about the new message. Leave them out of any Claude Fable 5.2 prompt where the model should go on re-examining what it said before. Anywhere else, run a test first to see whether the model still points out its own mistakes, and adopt the lines only after that check.